Token counts keep climbing in a competitor-tracking tool for bakery chains. Each report triggers many lookups, and the developer notices that most of the retrieved text has nothing to do with the question asked.

The cause is how basic web search (`web_search_20250305`) works on the Claude API: every search result is loaded into Claude's context window, relevant or not. Dynamic filtering addresses this. With `web_search_20260209` or a later version, Claude writes and runs code that sifts the results first, and only relevant content enters the context window. Search-heavy requests use fewer tokens as a result.

The fix is a change to the tool's `type` in the Messages API request, shown here in JSON:

```json
{"type": "web_search_20260318", "name": "web_search"}
```

Dynamic filtering needs a Claude 4.6 or later model, such as `claude-opus-5-6`, or Claude Mythos Preview.